The `/ip-legal:takedown` skill in the ip-legal plugin of Anthropic's claude-for-legal repository lets one mode hand off to another. When `--respond`, the mode that triages a received DMCA notice, recommends a counter-notice, the work chains into:

```
/ip-legal:takedown --counter
```

Two conditions apply to the handoff. The triage memo must have been reviewed, and the decision to counter must have been made deliberately.